**Q: Shoe in 8 colors, 14 sizes. Too big for one commerce-agents family. How to model?**

A: Split it by the leading option. The backends guide in Anthropic's commerce-agents repository says to serve a variant matrix that is too large as one family per leading option, and its own example is yours: a shoe in eight colors and fourteen sizes becomes eight families of fourteen variants each.

The limit comes from how details are returned. All variants of a family arrive in one fenced result capped at `max_fenced_chars`, 12,000 characters by default, which fits up to about sixty compact variant rows. Eight colors by fourteen sizes is well beyond that, and an oversized result is cut short with no error. Fourteen variants per family fit within the cap.